A client of the Access Transparency transparency log (beta) handles two temporary failures by waiting. When it exceeds the rate limit, shared with the Compliance API for each parent organization, it gets `429` and follows `retry-after`. When the log is briefly unavailable, it gets `503` and retries with backoff. Key problems differ: an expired, deactivated or invalid key yields `401`, and a missing scope yields `403`. Even the text and binary endpoints deliver these failures in the standard Compliance API JSON error envelope.